**`baseline/ref/<id>.html`**

`baseline/ref/<id>.html` is an example path for the frozen reference in a pairwise eval of a Claude app: the baseline's outputs, saved to disk once. It matters when hillclimbing, that is, improving the app over repeated rounds against the same eval. Each later variant produces fresh output, and the judge compares it with these stored artifacts. The reference is never regenerated, because doing so silently changes what "win rate" means from one round to the next.